To upload a large file to the Claude API from Ruby without paging it into memory, or to have the file name sent along, hand the Anthropic Ruby SDK a `Pathname`. Content can also be passed directly, either as a `StringIO` or raw, such as the result of `File.read("/path/to/file")`, and further input types are accepted too. The method that receives the file is `anthropic.files.upload`, and `id` is read from the metadata it returns.

```ruby
require "pathname"

anthropic = Anthropic::Client.new
file_metadata = anthropic.files.upload(file: Pathname("/path/to/file"))
puts(file_metadata.id)
```